# Test plan: integration checks for a WIF provisioning tool

The tool under test manages Workload Identity Federation (WIF) resources on Claude Platform through the Admin API. In CI it runs with a federated token, meaning an `org:admin` OAuth token that acts as a service account and not as a user. Each case states the behavior the platform is expected to show.

| # | Action | Expected result |
| --- | --- | --- |
| 1 | List service accounts using an Admin API key | Refused; these endpoints take no Admin API keys, even for reads |
| 2 | Create a rule with `oauth_scope` `workspace:inference` | Allowed |
| 3 | Create a rule with `oauth_scope` `org:admin` | Refused; OAuth callers are limited to `workspace:developer` and `workspace:inference` |
| 4 | Create a service account with `organization_role` `admin` | Refused for a federated token |
| 5 | Resend `admin` on an account that already has it | Also refused |
| 6 | Invite or remove an organization admin | Not possible with a federated token |
| 7 | Archive an issuer while a live rule references it | `400` |
| 8 | Archive the rule, then the issuer | Both succeed |
| 9 | Archive that issuer a second time | Succeeds, because archiving is idempotent |
| 10 | List issuers without `limit` | At most 20 items on the page |

**Fixtures.** Case 5 needs an admin service account prepared by hand, with an interactive token or in the Claude Console. The suite's own credential depends on such an account, since an `org:admin` rule can target only a service account whose role is `admin`.

**Notes.** Repeat cases 7 to 9 with a service account in place of the issuer. For case 10, add boundary runs at 1 and 100, the ends of the accepted range. Skip page-size tests for a rule's workspace list, which is returned whole.